`request_too_large` (413) and `prompt is too long` (400) are two separate Claude API errors for oversized input. The 413 is returned when the request body exceeds the maximum size or when image data is too large. The 400, of type `invalid_request_error`, is returned when the input goes over the model's context window. Code that handles oversized input has to recognize both, since catching only the 413 leaves context-window overflows unhandled.